**Telling tag update failures apart**

An HTTP status alone doesn't identify why a Claude project tag update failed, since several causes share one status. `cmek_key_disabled`, `invalid_tag_value` and `tag_key_archived` all arrive as 400, while `sandbox_egress_restricted` arrives as 403. Error handling should also allow for the API's general HTTP errors. To get the specific cause from Update Project Tags (beta Admin API, eligible Claude Enterprise organizations), read `error.details.error_code` in the response body.